**Q: My cousin cleans houses and someone told her about Ask Aya. I'm a little skeptical of these apps, so I wonder whether there are any numbers on whether people did anything with its advice.**

A: There are two figures from beta testing. Anthropic's customer Q&A with the National Domestic Workers Alliance (NDWA), the organization that built Ask Aya on Claude, reported that 93% of beta testers acted on the tool's advice. It also reported that 25% negotiated increases in compensation. Both numbers describe the beta testers specifically. Ask Aya is NDWA's AI support tool for nannies, house cleaners, and home care workers, and the workers it serves govern it.